`/code-review` normally runs as a background subagent in a Claude Code terminal session, but three conditions put it in the foreground. The first is non-interactive mode, with the `-p` flag or the Agent SDK, where Claude Code waits for a local review and includes the findings in the response. The second is setting `CLAUDE_CODE_DISABLE_BACKGROUND_TASKS` to `1`, which also turns off other background task features. The third is running `/code-review` again while an earlier review is still in progress.